**How many items per batch in the IPGeolocation.io MCP Server, and which tools do batches?**

Bulk operations in the IPGeolocation.io MCP Server use a default cap of 1,000 items per request. That figure is a default, and it is stated for this MCP server specifically. Three of the server's 16 tools carry "bulk" in their names: `bulk_lookup_ip`, `bulk_security_check` and `bulk_parse_user_agent`. They sit beside the tools `lookup_ip`, `check_security` and `parse_user_agent`. With the default cap, a list of 2,500 items exceeds what a single request takes and would need to be divided among at least three requests.